**Q: What's in the telemetry that Claude for M365 sends, and where does it go?**

Claude for M365 reports usage events to Anthropic's server at `pivot.claude.ai`, and the server forwards them to Anthropic's event logging service. An event has a name and a set of properties, such as counts, durations, the model, and the Office app along with its platform and version. It also includes the device identifier and an ID for the task pane session.

With a Claude account sign-in, the account ID and organization ID are added. Users who are signed in to Office contribute further identifiers, including the Entra ID tenant ID and the domain of their email address.